# Briefing: what to know before adopting the claude-cookbooks summarization evaluation

**What it is.** Anthropic's claude-cookbooks repository on GitHub contains a guide at `capabilities/summarization` that explores how Claude can summarize and synthesize information drawn from multiple sources. The tutorial itself is the notebook `guide.ipynb`. Beside it sit `data/`, which holds files for examples and testing, and `evaluation/`, which holds evaluation scripts for the Promptfoo evaluation tool.

**What a machine needs.** Promptfoo depends on node.js and npm being installed. Two ways of getting the tool are available, installing it through npm or running it directly through npx, and the guide takes the npx route.

**What gets tested.** The suite mixes home-made and built-in checks. Three are custom evaluations, found in `bleu_eval.py`, `rouge_eval.py` and `llm_eval.py`. The fourth is the contains method, which comes with Promptfoo out of the box. This mix is possible because Promptfoo supplies various built-in test types and also accepts test types that users define themselves.

**What to expect from a run.** The evaluation README gives two cautions. The first concerns capacity: a complete run may need rate limits that are higher than normal, so the README suggests considering only a subset of the tests. The second concerns outcomes. In the authors' words, "Not every test will pass out of the box - we've designed the evaluation to be moderately challenging."